`dialogExpiry`, the Claude Code key that sets how long dialogs such as those forwarded to a remote client wait for an answer, takes a string. The accepted values are `"60s"`, `"5m"`, `"10m"`, and `"never"`, which disables the deadline. The default is `"5m"`. Its scope is user settings (`~/.claude/settings.json`) or the managed settings an organization deploys, and it requires v2.1.224 or later. For one session, the `CLAUDE_CODE_USER_DIALOG_TIMEOUT_MS` environment variable takes precedence over the key.

```json
{
  "dialogExpiry": "10m"
}
```